**`NWS_API_BASE` and `USER_AGENT` in the TypeScript MCP weather server**

`NWS_API_BASE` holds the base URL of the National Weather Service (NWS) API, the data provider for the TypeScript Model Context Protocol (MCP) weather server quickstart. Its companion `USER_AGENT` holds the string sent in the `User-Agent` header. Both constants are defined near the top of `src/index.ts`. Requests also carry an `Accept` header with the value `application/geo+json`.

```typescript
const NWS_API_BASE = "https://api.weather.gov";
const USER_AGENT = "weather-app/1.0";

const headers = {
  "User-Agent": USER_AGENT,
  Accept: "application/geo+json",
};
```